**Q: Can I control what the server does to an image I send through the Claude Messages API before the model sees it? And what happens if I pass an empty object there?**

`ImageTransformationsParam` is the object for that. It configures the transformations that the server applies to an image before the model observes it. Each key names a condition that the server transforms images for, and the key's value selects the transformation that is applied. Any key you omit keeps its default behavior, so you set only the conditions you want handled differently. An empty object, `{}`, is equivalent to omitting the field altogether, which means the defaults stay in effect for that image.